**I pay some freelancers through QuickBooks and sometimes the same people through PayPal, where all I see is an email address. How does the tax-season-organizer example avoid listing them twice?**

It cross-references the two lists and sums payments to the same person. In the year-end 1099 worked example of the tax-season-organizer skill (Anthropic's Small Business plugin), the PayPal recipient jenna.torres@email.com is matched to the QuickBooks vendor Jenna Torres. Her USD 8,400 from QuickBooks and USD 1,200 from PayPal become a single total of USD 9,600, with the note "Same person — email match."

A PayPal recipient with no QuickBooks counterpart is not dropped. The example gives a PayPal-only payee, shown as Northwind Design with the owner unknown, its own row for USD 2,100 and notes that it is not in QuickBooks. All names and amounts are sample data for 2024.